**A version that was waiting for its scan and never went live**

Consider an organization-owned plugin in Claude Enterprise with a new version waiting on its content scan. If a pipeline rolls the plugin back or selects some other version during that time, the waiting build remains in storage, but members receive it only when somebody selects it explicitly. The reason is that a successful served-version change in the Plugins API, sent to `POST /v1/organizations/plugins/{plugin_id}`, cancels the wait as one of its effects.